**A user sees "host git credential helper returned no credential" on the Plugins page. Did I misconfigure a token somewhere?**

You don't supply a token in this setup. The message appears in Claude Desktop on 3P when the marketplace entry's `credentialKind` is `"userGit"`, which relies on the user's own git credential helper, and that helper returned no credential for the repository's host.

Ask the user to run this in their own terminal:

```
git ls-remote <repository URL>
```

They should complete the sign-in so that their credential helper stores the credential. After that, they click **Retry** in the banner on the **Plugins** page, and the marketplace's plugins appear without an app restart.